To fill in the 'description' field of an MCP (Model Context Protocol) tool built with FastMCP, a developer writes a docstring on the tool function, and FastMCP uses it automatically. Anthropic's mcp-builder skill models such a docstring in three parts in its Python guide. Prose explains what the tool does. An Args block names every validated input with its type, for instance `param1 (str)`, `param2 (Optional[int])` and `tags (Optional[List[str]])`. A Returns block states the output: `str: JSON-formatted response containing operation results`.